After a rollback of self-hosted Claude Managed Agents to release 0.16.x or an older one, an existing session may fail each turn with the text `The block is bound to a different conversation` if you use the Claude API. With another provider, the equivalent text is `the model request failed with status 400`. Such a session isn't lost: upgrading again lets it continue, so use a new session until then. Both texts belong to `model_request_failed_error`.